An architect at a train-timetable app sketches the public service that publishes the team's signing keys, and pauses at the line linking it to the identity server's privileged socket. She would prefer that service had no such access.

The service is the SPIRE OIDC Discovery Provider, from which Anthropic fetches keys to validate workload tokens (JWT-SVIDs) for Workload Identity Federation with the Claude API. It has two connection options. The `server_api` block connects to SPIRE Server's privileged API socket:

```text
server_api {
    address = "unix:///run/spire/sockets/private/api.sock"
}
```

The `workload_api` block, with the fields `socket_path` and `trust_domain`, obtains the bundle through a SPIRE Agent's Workload API instead. It is the choice when the provider should not have access to the Server API, as in her design, or when the provider runs on a node that cannot reach the Server.